`ant` CLI 1.7.0, dated 2026-05-06, widened the API coverage of Anthropic's command-line tool for Managed Agents. The release added support for multiagents and outcomes, for webhooks and for vault validation. It came one day after version 1.6.0 and one week before version 1.8.0, which added the cache diagnostics beta.